Delete Service Account Workspace Member, used on an explicit default-workspace row, deletes that row but leaves the service account in the default workspace. In the Claude API, a service account's default-workspace membership can be either an explicit row or an implicit membership. Once `DELETE /v1/organizations/workspaces/{workspace_id}/service_accounts/{service_account_id}` removes the explicit row, the service account reverts to the implicit `workspace_user` membership. A further delete against that implicit membership returns 200 and changes nothing. The endpoint is among the beta organization endpoints.